**Limits of the critical-path check in Claude Code**

The critical-path check inspects `rm` and `rmdir` commands for targets such as the filesystem root, your home directory, or your working directory. When the check misses a command, that command receives no special handling. Whatever approves Bash commands in the session can then approve it without a prompt: an allow rule, `bypassPermissions` mode, or the sandbox's auto-allow mode. The check also covers only `rm` and `rmdir`, so a different command that has been approved can delete a critical path as well.